**Q: If a true/false sandbox option in our Claude Code managed policy is garbage, say a misspelled word, does it just get ignored?**

Usually not. From v2.1.283, Claude Code treats an invalid Boolean in a managed `sandbox` block as whichever value keeps the sandbox strictest, until you fix it. The direction depends on the key:

- A key that turns on the sandbox or one of its restrictions, such as `enabled` or `network.allowManagedDomainsOnly`, counts as `true`.
- A key that loosens the sandbox, such as `allowUnsandboxedCommands`, counts as `false`.

Two cases fall outside this rule. A quoted `"true"` or `"false"` simply counts as that Boolean, and an invalid `failIfUnavailable` is dropped instead of being read as `true`.